SEP-2133 (created 2025-01-21) sets a mandatory security rule for Model Context Protocol (MCP) extensions: each one MUST implement all related security best practices in the area that it extends. An extension is an optional addition that defines capabilities beyond the core protocol, such as a distinct feature like authentication. Adopting an extension is optional, but the extension's own duty to follow those practices is not. SEP-2133 is a Final proposal kept as a historical record; the current MCP specification carries the authoritative requirements.